Someone reading the code of Claude Commerce Agents may want to know why its shopping agent and merchant agent were designed the way they are. The reasoning behind those design decisions in anthropics/commerce-agents is set out in a blog post on claude.com. Its title is "The anatomy of effective commerce agents", and its address is claude.com/blog/the-anatomy-of-effective-commerce-agents.